**Removing bookmarks and saved permission modes after uninstalling Claude Code from VS Code**

To clear your bookmarks and the permission mode saved for each session in the Claude Code VS Code extension, delete the extension's storage directory. Its path depends on the platform, and the commands here apply to a local VS Code window. In Windows PowerShell, run `Remove-Item -Recurse -Force "$env:APPDATA\Code\User\globalStorage\anthropic.claude-code"`. On Linux, run `rm -rf ~/.config/Code/User/globalStorage/anthropic.claude-code`. On macOS, run `rm -rf ~/Library/"Application Support"/Code/User/globalStorage/anthropic.claude-code`. On all three systems the directory sits under `globalStorage` and is named `anthropic.claude-code`.